When a Claude Code session on a current native 1M model, such as Opus 4.7 or later, runs past 400K tokens without compacting, it may be using a 1M default window. Updating an old install or setting a smaller auto-compact window makes it compact earlier. The 1M default applies on versions before v2.1.334 (in local Desktop sessions, the Code tab's version counts and may not match the terminal's), and in Desktop scheduled tasks, cloud scheduled tasks and self-hosted environment sessions.